"Campaign Works on Web but Not Mobile" is an entry on the Android troubleshooting page of the Zoom plugin's virtual-agent skill, part of Anthropic's knowledge-work-plugins repository. It asks the developer to verify two things. One is that the campaign's targeting includes mobile. The other is that the WebView build uses the same API key and environment pair, which the page abbreviates as "API key/env pair".